Self-hosted Claude Managed Agents on Kubernetes has prerequisites beyond the cluster itself:

* PostgreSQL 16 or later, reachable from the cluster.
* An image registry that the cluster can pull from.
* A Claude API key, which the server uses for model calls. A different inference provider is also possible.
* Cluster-admin rights or the equivalent, because the install creates namespaces, Roles and a ClusterRoleBinding.
* `helm`, `kubectl`, `docker buildx`, `openssl` and the `ant` CLI on your machine.